**Q: Can a skill run automatically in Claude Cowork? I figure I'd schedule /headcount-recon and shut my laptop for the weekend.**

Scheduling works, but shutting the laptop is a problem if the files are local. To schedule a skill such as `/headcount-recon`, a saved headcount reconciliation carrying your own rules, either ask Claude to set up a scheduled task or open Scheduled in the sidebar. The skill then runs against the newest roster and payroll automatically. When a scheduled task uses a folder on your computer, that computer has to stay on and awake with the Claude desktop app open so Claude can access the folder.